# Timeline: legal-owned work from Day 1 to Day 180 in the integration-management skill

Anthropic's claude-for-legal repository has a corporate-legal skill, integration-management, whose `--init` mode generates a standard post-closing M&A workplan. These are the items tagged legal-owns. Required Consents are the consents named in the purchase agreement's schedule.

**Day 1 (target date: seven days after close)**
- Critical: entity name change filing, if the acquired entity is being renamed; bank account signatory updates; executing any IP assignments deferred from closing; confirming that the D&O tail policy is bound for the acquired entity's directors.
- High: notifying the registered agent of the ownership change; transferring domain names and social media accounts; Secretary of State ownership notifications where state law requires them.

**Day 30**
- Critical: the initial Required Consents push, contacting every counterparty and documenting the outreach.
- High: recording patent and trademark assignments at the USPTO; trademark assignment recording; finishing assignment analysis for tier 1 (Required Consent) and tier 2 (material, consent-required) contracts; final confirmation of the insurance tail policy.
- Medium: copyright assignment filing.

**Day 90**
- Critical: the Required Consents deadline, when each must be obtained or escalated; resolving Tier 3 contracts, which have change of control provisions.
- High: recommending whether to keep the entity separate, merge it or dissolve it; documenting benefits plan assumption or termination; a secondary push on outstanding consents.

**Day 180**
- High: the merger filing if the decision was to merge, or the dissolution filing if it was to wind down; full novation of contracts that need the acquiror's name.
- Medium: noting the upcoming expiry of rep survival.